Enterprise-managed authorization, a Claude beta announced on June 18, 2026, gives admins an optional restriction alongside provisioning MCP connectors through an identity provider (IdP). An admin can require that a connector only ever connects through the IdP. The effect of that requirement is that personal accounts are kept out of work tools.